Two volunteers maintain the website of an open-source mapping library, and each has a separate GitHub login. Their PHP helper lets an agent use GitHub's remote tool server. The current plan is to copy the whole agent once per volunteer, with a different token baked into each copy.

Claude Managed Agents (beta) makes the copies unnecessary, because it keeps an MCP server's configuration apart from its credentials. An MCP server is an external server that supplies tools to the agent. The agent definition holds only that server's name and URL and carries no auth. Tokens are stored in a vault, which is a store of credentials. When a session starts, it attaches the vault or vaults holding credentials for those server URLs. In the PHP SDK the argument is `vaultIDs`:

```php
$session = $client->beta->sessions->create(
    agent: $agent->id,
    environmentID: $environment->id,
    asyncTools: ['type' => 'enabled'],
    vaultIDs: [$vault->id],
);
```

One stored agent ID serves both volunteers, and each session names the right vault.